An IAM Deny on `aws-external-anthropic:CreateBatchInference` plus `aws-external-anthropic:CreateFile` shuts off batch processing and file upload for a workspace on Claude Platform on AWS. It is useful where that workspace handles Zero Data Retention (ZDR) data that must not persist server-side. Only creation is stopped: any other file or batch action stays undenied unless the statement names it too.

```json
{
  "Effect": "Deny",
  "Action": [
    "aws-external-anthropic:CreateBatchInference",
    "aws-external-anthropic:CreateFile"
  ],
  "Resource": "arn:aws:aws-external-anthropic:us-west-2:123456789012:workspace/wrkspc_01AbCdEf23GhIj"
}
```